# Design Note: An MCP Server in Front of a Job-Based API

**Context.** This Model Context Protocol (MCP) server exposes two tools, a cloud deployment and a bulk import. Both call an external API that already identifies its work by job ID, and both can run for many minutes.

**Decision.** The server uses MCP Tasks, the extension that replaces a blocking response with a task handle. For a server that wraps a system with job IDs, such as cloud deployments, async APIs or queued work, the pattern is to return a task when the job is created and to resolve that task when the job completes.

**Why tasks fit.** Operations that last minutes or hours, including CI pipelines, batch data processing and model training jobs, are a core use case. The import tool also handles many items, and partial progress matters to its users, so the server reports progress in the task's status messages.

**Creation.** On a `tools/call` from a client that declared the Tasks extension, the server replies with a `CreateTaskResult`, identified by `resultType: "task"`. The reply includes the `taskId`, the initial status, a TTL and a suggested polling interval. Order matters here, because the task is durably created before the response goes out.

**Cancellation.** A client may send `tasks/cancel` at any point. Cancellation in MCP Tasks is cooperative, meaning that the server acknowledges the client's intent but is not obligated to halt the work. If an external job cannot be stopped once it has started, the server acknowledges the request and lets the job run.

**Reference.** Implementers work from the full specification in the modelcontextprotocol/ext-tasks GitHub repository (https://github.com/modelcontextprotocol/ext-tasks).